**Finding admin changes to a self-hosted runner queue in the Compliance API**

When an admin drops a Claude Code session from a self-hosted runner pool's queue, gives it another attempt at runner provisioning, or sends it to a different runner, the Compliance API logs the intervention. The values `"dismissed"`, `"provisioning_retried"` and `"requeued"` appear in the record's `action` field, which can also hold `"unspecified"`. Anyone listing activities with `GET /v1/compliance/activities` sees these records under the type `claude_code_runner_pool_session_queue_updated`.